An airline desk clerk, with a traveler waiting, asks a luggage-tracing agent where a bag went. The reply walks through every scan it checked and names the bag's location in the last line. The developer considered code that would move the final paragraph to the top.

A brevity prompt for Claude Fable 5, the model behind the agent, handles the order directly:

```text
Lead with the outcome. Your first sentence after finishing should answer "what happened" or "what did you find": the thing the user would ask for if they said "just give me the TLDR." Supporting detail and reasoning come after.
```

The TLDR is the one-line takeaway, here something like "The bag is in Lisbon and is booked on tonight's flight." The scan history and reasoning still appear, but afterward. Claude Fable 5 follows instructions well enough that a short prompt like this can steer the behavior.